**I keep seeing "Rivet" among Zoom's repos. It's just a webhook helper, isn't it?**

Webhooks are only one part of it. Rivet is a Zoom API library, published in the `zoom/rivet-javascript` repository, and it brings together auth, webhooks and API access. The official repository list in the Zoom plugin from Anthropic's `knowledge-work-plugins` repository files it under REST API with the description "Rivet API library (auth + webhooks + API)". To see Rivet in an application, look at the companion repository `zoom/rivet-javascript-sample`, which is a standup bot built with it.